**Q: Which tools do I need to hook up before Claude Cowork can write a support incident postmortem?**

Add one connector for each tool you want Claude to use. Three are relevant here:

- **Slack** lets Claude read the war-room channel end to end and collect every status update, decision and timestamp.
- **Zendesk**, added as a custom connector, supplies every ticket opened during the impact window, in the customer's own words.
- **GitHub** is optional. It lists the deploys and merged changes from the 24 hours before the incident started.

You stay in control of permissions and access for all of these tools.